Roofing crews check a C# scheduling assistant before climbing up, and it relies on an outside weather feed that sometimes times out. The developer wants each failure recorded and a clear sentence passed to Claude.

Both happen inside the tool, because the C# SDK's tool runner (beta) has no hook for inspecting a result before it is sent. The `Run` delegate of a `BetaRunnableTool` receives the tool call and a cancellation token. Read arguments from `toolUse.Input`, forward the token to the external call, and catch `HttpRequestException`:

```csharp
Run = async (toolUse, cancellationToken) =>
{
    try
    {
        return await CallExternalWeatherService(
            toolUse.Input["location"].GetString()!,
            cancellationToken
        );
    }
    catch (HttpRequestException ex)
    {
        // log the failure here
        throw new BetaToolError($"Weather service unavailable: {ex.Message}");
    }
},
```

`CallExternalWeatherService` is the developer's own method. The runner turns the `BetaToolError` into a `tool_result` with `is_error: true`, and its text is the message Claude sees.